Q: I guessed there'd be a `tools` subpackage in Anthropic's Java SDK, but my imports for Claude's memory, tool search and web search tools all come up red. Where do those classes live?

A: All three sit in `com.anthropic.models.messages`, the package that holds the non-beta request and response types such as `MessageCreateParams` and `Message`. The imports are:

```java
import com.anthropic.models.messages.MemoryTool20250818;
import com.anthropic.models.messages.ToolSearchToolRegex20251119;
import com.anthropic.models.messages.WebSearchTool20260318;
```

These features are non-beta, so requests that use the classes go through `client.messages()`. One condition applies to the last import: `WebSearchTool20260318` is for Claude 4.6 and later models, Fable and Mythos included. Older models, Vertex, and Foundry deployments hosted on Azure use `WebSearchTool20250305`.